After listing the call sites that must change for the move from `anthropic` 0.x to 1.x, a Python developer needs a second way to confirm that the list is complete. Since the required edits are almost all mechanical, static type checking catches nearly every one, provided the 1.x SDK is already installed. Running `pyright` or `mypy` at that point produces output to compare with the list.